**A conversation about an old beta header**

Ines found the value `code-execution-2025-05-22` in a reporting job's configuration and asked Tomas what it was for.

"That's the beta header that went with `code_execution_20250522`," he said, "the legacy version of Claude's code execution tool. It could run Python and nothing else."

"Do we still need it?"

"Not after we upgrade. From `code_execution_20250825` onward no beta header is required, and the tool handles Bash commands and file operations."

Ines worried that the job's prompts, all written around Python, would need rewriting. Tomas said they would not: existing Python execution keeps working exactly as before, and a Python-only workflow needs no changes. "The thing to look at is any code that picks apart the response blocks. The result types are different in the current versions, so a parser needs a review."

"And the request itself?"

He showed her the edit to the tool definition:

```diff
- "type": "code_execution_20250522"
+ "type": "code_execution_20250825"
```

She pointed out that the new string did not look like the most recent one. Tomas agreed. The latest version is `code_execution_20260521`, and `code_execution_20260120` sits between the two. "Going from one of those three to another is just another edit to `type`," he said. "All three send back the same documented response blocks, so the parser work we do for this migration holds if we move to `code_execution_20260521` next month."

Ines removed the header, changed the type, and opened the response parser.